**Q: One thread in my Managed Agents workflow run is heading in the wrong direction. Can I message it or interrupt just that thread?**

No. In Claude Managed Agents dynamic workflows (beta), the server creates session threads for a run as its workflow needs them. Their `type` is the ordinary `session_thread`, and you can list, read and stream each one like any child thread. What you can't do is send input to one or interrupt it by its ID.

The way to stop a run's threads is to ask the agent to stop the run. A run that the agent stops ends with `workflow_run.status_ended` carrying `result.type` `stopped`.